Over a weekend, a property-listing site's encryption key sat disabled by mistake. On Monday the developer turned it back on and waited for the missing listing descriptions to appear. None did.

His Claude Platform workspace has a customer-managed key (CMEK), which the site holds in its own key management service and Anthropic uses to encrypt its data. Access can come through Enterprise Frontier Safeguards, currently in beta. Re-enabling a revoked or disabled CMEK, or restoring Anthropic's access to it, is the right fix, but it doesn't replay anything. Requests that failed while the key was off aren't retried, so he has to find the listings without descriptions and send those requests again himself.

He also shouldn't expect the weekend to have extended how long stored data is kept. Retention periods continue to run the whole time the key isn't working.